An eval harness's token ledger is the harness's own accounting of cost, and it can show larger reductions than Claude API billing does. The API bills cached tokens using exact token counts from the cache breakpoints, while a harness may count cache reads and writes differently. In a measured frontier-hard migration, the ledger put the winner at -43% against the old-model baseline. Re-pricing both arms the API's way gave about -40%. Either accounting compares the arms like-for-like, provided both arms are priced on the same one.